**Q: I moved `agents.create()` into a tidy helper function that my webhook handler calls whenever an event arrives. This is for Claude Managed Agents. Good enough?**

No, because the helper still runs once per request. An `agents.create()` call inside any function that executes per request or per cron tick is a mistake, however neatly it is wrapped. An agent is a persistent, versioned configuration, and recreating it each time accumulates orphaned agents, adds create latency and defeats versioning.

Hoist the call into one-time setup and persist the agent ID that it produces. The webhook handler should then only start a session, which is one stateful interaction with the existing agent. With the Python SDK's `client.beta` namespace:

```python
def handle_webhook(event):
    return client.beta.sessions.create(
        agent=AGENT_ID,  # saved during one-time setup
        environment_id=ENVIRONMENT_ID,
    )
```